**Checking or editing an organization's IP allowlist from TypeScript**

To edit an organization's IP allowlist, a program sends a POST to `/v1/organizations/ip_allowlist`; to check it, the program sends a GET to that path. The path carries no identifier, so the matching calls in the Anthropic TypeScript SDK have no ID argument. A `BetaIPAllowlist` is the result of both requests. The beta methods are `update` for the edit and `retrieve` for the check, found on `client.beta.organization.ipAllowlist`.

```ts
// edit -> BetaIPAllowlist
client.beta.organization.ipAllowlist.update({ ...params })
// check -> BetaIPAllowlist
client.beta.organization.ipAllowlist.retrieve({ ...params })
```